Confident calls to an API that doesn't exist are not the result of Claude looking something up and failing to find it. Lydia Hallie's claude.com article on Claude Code, published July 7, 2026, traces them to the model's trained weights, which generate a sequence of tokens that looks plausible given the patterns seen in training. The article's term for this kind of output is a hallucination.